Lever selection in the measured search for a Claude API workload decides which latency changes get tested on the eval. Three groups are in: every lever that fits the workload's shape, anything the user named, and any newer lever. Excluding a lever as "not available" requires confirming that status on the lever's current documentation page; a cached availability table alone is never enough. The reason is that a skip is the one decision the eval never gets to correct.